A float can go out in place of an integer field when a Go request to the Claude API needs it. The Anthropic Go SDK lets you supply extra body entries as a map, and any entry sharing a key with a struct field wins over that field. In the line below, `x` is sent as 0.01 rather than as an int. The method is `.SetExtraFields(map[string]any)`, and for security reasons it should never be fed untrusted data.

```go
p.SetExtraFields(map[string]any{"x": 0.01})
```